**Does my school have its own rules for using Claude for Education?**

*I just started teaching here and got a Claude for Education account through the university. Before I build it into my routine, is the deal with Anthropic the only thing I need to think about, or could the school have rules of its own?*

The school could well have them. A university may maintain its own internal policies on the usage of Claude for Education, and you should refer to your university's policies for guidance. Those internal policies are a separate matter from the agreement between Anthropic and the university, which governs use of your Claude for Education plan account. If you have questions about the account after reading the policies, your university's administrators are the contact.